An IT administrator at a logistics company has forbidden several actions in Claude Code. Developers keep installing third-party add-ons that approve Claude's calls, and she worries that one of them will reverse her refusals.

Those add-ons are mods that handle the `tool.check` event, and Claude Code's built-in guard addresses this case. It loads by default with managed settings, a `managed-mcp.json` file, or a Team or Enterprise `/login` as the session's credential. When a mod that isn't her organization's approves Claude's call, two refusals then hold by default. A call that a deny rule refuses stays refused. A call blocked by a `PreToolUse` hook, a shell command that runs before the permission prompt, stays blocked, whichever settings file the hook comes from.

These outcomes concern Claude's calls. She shouldn't rely on a permission rule to stop a tool call that a mod makes itself.